**Writing a custom hillclimb adapter: which keys go in the variant-vs-baseline comparison object?**

That object is a `PairedDelta` in the hillclimb state schema (v2), the format of the `state.json` file that an adapter hands to the `report.html` renderer. It carries five fields:

- `mean`: the mean of the per-case values `variant_mean - ref_mean`
- `ci_lo` and `ci_hi`: a Wald confidence interval over those per-case deltas
- `n`: the number of cases present in both variants
- `significant`: true when the interval excludes zero

A variant stores these under `paired`, keyed by split and then by metric id:

```json
"paired": {
  "val": {
    "accuracy": { "mean": 0.08, "ci_lo": 0.02, "ci_hi": 0.14, "n": 40, "significant": true }
  }
}
```

Here the interval runs from 0.02 to 0.14 and excludes zero, so `significant` is true.